**What "triggered" means for an Agent Skill**

In trigger testing, "triggered" has a precise meaning: the agent loaded the Agent Skill's `SKILL.md` file during the run. A run in which the agent went ahead without consulting the skill counts as not triggered. Most agent clients offer some observability for telling these outcomes apart, such as execution logs, tool call histories, or verbose output. The client's own documentation explains which of these it provides and how to see the skills consulted.